File checks are a beta capability of Inference hooks, offered to Claude Enterprise organizations. For some member uploads on claude.ai, Anthropic sends the file's details to the organization's AI security server, which can allow or deny the upload before the file is stored or reaches Claude. The feature isn't a hard boundary: a member who sets out to get around it can do so. Some organizations can't use it at all, such as those on a HIPAA-ready Enterprise plan.